**Watching traffic while using Tools or Resources in the MCP Inspector**

To keep an eye on traffic without leaving Tools or Resources, pin the monitor group in the MCP Inspector web client. Tasks, Logs, Protocol, Network and Console then move out of the tab bar into a column on the right, between 480 and 720 pixels wide, with a lower maximum on narrow windows to preserve 768 pixels for the main area. A reload remembers both the width and the chosen tab. Panels there show a compact header filter and put sort, Refresh, Clear and Export under More actions. This column is the monitoring sidebar.